**We're swapping admins by script: old one out, new one in. Does the order of the Admin API calls matter?**

It matters if the outgoing person is the only admin of your Claude Console organization. Promote the replacement first, then demote or remove the old admin:

```
POST   /v1/organizations/users/{user_id}    (give the replacement the admin role)
DELETE /v1/organizations/users/{user_id}    (remove the outgoing admin)
```

In the reverse order, the organization would be left with no admin, so the request fails with a 400 and `cannot_remove_last_rbac_role` in `error.details.error_code`. Taking away the sole admin's role fails the same way as removing the person.

Both calls need a credential that can manage admins, such as an access token that an admin gets by signing in with the `ant` CLI, used from a listed address if IP allowlisting is on.